An architect is writing instructions for an agent with a wide, multi-phase job in a Claude Code plugin. His draft keeps growing, and he wants to know how long is reasonable and where to stop.

The largest tier in plugin-dev's system prompt design guide is the comprehensive agent, with a system prompt of about 2,000-5,000 words. It contains a complete role with background, comprehensive responsibilities, a detailed multi-phase process, extensive quality standards, multiple output formats, many edge cases, and examples placed within the system prompt itself.

The guide also sets a ceiling: "Avoid > 10,000 words", because such a prompt is too long and brings diminishing returns. With his draft near 9,000 words, he trims it toward the 2,000-5,000 range while keeping each of those seven parts, including the in-prompt examples.